**A crossword builder with an old model and a new one**

A puzzle publisher drafts crossword clues with a Claude 4.5 model and checks finished grids with a Claude 4.7 model. The developer wrote one helper that turns reasoning on for both, and whichever value she chooses, one of the two calls fails.

On the Claude API, the `thinking` type has to match the model generation. Claude 4.5 and earlier models that support only extended thinking take a token budget, where `N` is the number she sets:

```text
thinking: {"type": "enabled", "budget_tokens": N}
```

Claude 4.7 and later models don't support extended thinking. They use adaptive thinking, with `output_config.effort` to control thinking behavior:

```text
thinking: {"type": "adaptive"}
```

A mismatch in either direction returns a 400 `invalid_request_error`, so her helper should pick the value according to the model being called.